# Checklist: From Sending a Claude Tag Task to Using the Result

Use this sequence after handing a task to Claude Tag, which is Claude working in your Slack workspace.

**Confirm pickup.** Look at the bottom of the thread. A working indicator appears there once Claude has picked the task up.

**Follow progress.** Multi-step tasks come with a checklist that Claude updates as it goes.

**Allow for silence.** The first reply on a long task can take a minute or more. A thread that is quiet under the indicator has Claude working in it, not stuck.

**Leave if you need to.** Closing Slack doesn't halt anything, because tasks run in the cloud and Claude carries on without you.

**Interrupt when necessary.** In a channel thread, select **Stop** on the working indicator. This option doesn't exist in a DM, which displays an "is thinking…" line with no **Stop** button.

**Read before using.** Match the depth of your review to what is at stake:

| Result | Review |
| :- | :- |
| A summary | Skim it |
| Something going to a customer | Read it carefully |
| Something changing a system | Read it carefully |

**Check doubtful results.** Ask Claude to show its work in the same thread, for example:

```text
Show your work for this result.
```

As an illustration, someone who asks for a summary and closes Slack can skim the result on return. If the next request in that thread is a message for a customer, that message gets a careful read before it goes out.